**Slice, summarize, check, rebuild (Python)**

Shrinking a Claude conversation in Python while saving its last turns takes four moves. Slice the list at `split = -2 * KEEP_TURNS` using `older, recent = history[:split], history[split:]`. Call `client.beta.messages.create` with `messages=older`, `betas=["compact-2026-09-04"]` and `compaction={"type": "summarize"}`, storing the response as `summary`. Test the stop reason, and rebuild only on success:

```python
if summary.stop_reason == "compaction":
    history = [{"role": "assistant", "content": summary.content}, *recent]
```

When the test fails, nothing is reassigned and the original messages remain. Together these steps form keep-tail compaction, a Claude API beta.